Suppose an agent has to locate a field on a site, enter a value, switch to a second tab and pull the text shown there. Every step happens inside a webpage, so page-aware operations are useful: `find`, `form_input`, `read_page` and `get_page_text` let Claude work with references to elements instead of relying on pixel positions alone, while ordinary clicks and typing remain available. These member tools belong to the browser use tool on Claude Platform, which suits such web-only work better than the computer use tool does.